Three people at a freelance-illustration marketplace want three things from the agent that drafts project briefs. The developer wants to see what it did on one odd run, the founder wants to know what that run consumed, and the operations engineer wants agent activity in the monitoring product the company already uses. Claude Managed Agents (beta) has a separate route for each.

The developer opens the session viewer in the Claude Console, which needs no code but is available only to Developers and Admins. The founder's answer lies in the session's `usage` totals (`Usage` in C# and Go), which accumulate token counts, server tool use, active time and list cost. The operations engineer sets up OpenTelemetry tracing, which brings the session's turns, model requests and tool uses into the team's own observability platform.